"Allow members to export their own data" is an organization setting on Claude Team and Enterprise plans. An organization Owner or Primary Owner turns it on. Once it is on, members can export their own chats by clicking "Export data" in Settings > Privacy. A member who can't find that button should ask an owner whether the setting has been turned on.